**Four mistaken assumptions about Admin API clients**

The Claude Admin API manages an organization's members, keys and workspaces, and SDK releases from August 26, 2026 on include it under the `beta` accessor. Each assumption below concerns a different SDK.

*"`limit=10` keeps my Python loop short."* It sets how many members arrive per page. A loop over `client.beta.organization.users.list(limit=10)` runs until the organization has no more members, because the iterator fetches the next page on its own. The belief often comes from the CLI, where `--limit 10` on `ant beta:organization:users list` really is a cap. Python code that wants ten members leaves the loop after the tenth.

*"Sub-resource names match across SDKs."* TypeScript writes the multi-word ones in camelCase: `apiKeys`, `rateLimits`, `serviceAccounts` and `externalKeys` stand for Python's `api_keys`, `rate_limits`, `service_accounts` and `external_keys`. Arguments travel in an object, as in `client.beta.organization.users.list({ limit: 10 })`.

*"Adding the Rust crate is the whole setup."* Admin API work calls for the `admin` feature: `cargo add anthropic --features admin`. After that, members are requested with `client.beta().organization().users().list(UserListParams::new().limit(10))`.

*"A Go paging loop is finished when `Next()` stops."* One step remains. With `users` as the pager returned by `client.Beta.Organization.Users.ListAutoPaging(ctx, params)`, the complete idiom has an error check at the end:

```go
for users.Next() {
	user := users.Current() // ...
}
if err := users.Err(); err != nil { /* handle */ }
```

`Next()` advances, `Current()` reads the item, and `Err()` is where a failure gets handled.